**Q: We run big Claude batches, and I assumed that when the model declines an item on policy grounds we have to write our own retry logic against another model. Is that right?**

No, the server can retry for you if you opt in. Each request's `params` in the beta Message Batches API (`POST /v1/messages/batches`) takes an optional `fallbacks` parameter naming one or more substitute models. They are tried in order: if the first also declines, the second gets a turn, and so on. To use the requested model's server-defined default configuration, pass a string:

```json
{"fallbacks": "default"}
```

Some models don't support fallbacks. On those, a list of fallback models returns a 400 error, while `"default"` runs the request on the requested model alone, so a declined request stays declined.